Grabbing the ID of just one agent for use in a later command takes a single line with Anthropic's `ant` CLI and Claude Managed Agents (beta):

```sh
FIRST=$(ant beta:agents list --transform id -r --max-items 1)
```

Drop the cap and the same command emits every listed ID, bare and one per line, which is the input `xargs` works with. The plain-ID output comes from `--transform id -r` on a list endpoint, and the cap that replaces `head` is `--max-items N`.